The appendix titled "Data Sources & Calculations" closes the HTML report template of the earnings-preview-beta skill, part of the partner-built S&P Global plugin in the anthropics/financial-services repository. Its table is divided into six groups, in this order: Quarterly Financials, Valuation, Transcript Claims, Estimates & Consensus, News & Analyst Commentary, and Stock Performance. Each group begins with a full-width header row, and the numbered reference entries follow beneath it.

```html
<tr><td colspan="4" class="appendix-group">Valuation</td></tr>
```